The values `off`, `optional`, and `required` belong to a Claude Desktop option named `chatsAndSessions`, which counts as `off` if the administrator leaves it unset. It arrived on 2026-12-15 in v19.28495.1 together with another option, `header`. Both were additions to the managed setting `usageTags`, which was in beta in that release.